**Briefing: the Tactiq plugin for Claude**

Tactiq is a plugin listed in the Claude marketplace, at claude.com/marketplace/plugins/tactiq. It lets a person search, read and summarise meeting transcripts and meeting summaries without leaving Claude. Three meeting platforms are covered: Google Meet, Zoom and Microsoft Teams. The listing page carries an "Add to Claude" link.

*What it brings into Claude.* The listing's tagline reads: "Your meetings in Claude: transcripts, summaries, quotes and decisions, with sources." That line names four kinds of material. A transcript is the written record of what was said in a meeting, a summary is a condensed account of it, a quote is a passage of someone's words, and a decision is something the participants settled. The tagline adds that this material comes with sources.

*How the listing frames its use.* The phrase used is "Meetings as context," meaning that past calls become material Claude can draw on when answering a question. Three sample lines of inquiry are offered: what was decided, who the user spoke with, and what has come up across any call. The scope claimed is broad, since the description closes with "Your entire meeting history, answerable." These descriptions are the listing's own claims about the plugin.